**Which comes first in Claude Managed Agents, the task or the stream?**

It can feel natural to hand an agent its task and then start watching, but Claude Managed Agents runtime code works the other way around. Once the session exists, the client opens the event stream, the channel on which status, tool-use and usage events arrive. Only with that stream open does it send the event that sets the agent to work. That last event is called the kickoff: `user.define_outcome` by default for a single deliverable, or `user.message` for conversational sessions.